**Q: I'm a junior associate and don't want to waste time asking the wrong things. What sort of questions is the CoCounsel Legal plugin for Claude good for?**

Use it for questions about U.S. law that can be answered from legal authority and commentary. The README for the CoCounsel Legal plugin, which brings Westlaw Deep Research into Claude, gives these examples:

- how courts have ruled on an issue
- what authority supports or challenges a position
- the elements or defenses of a claim
- the governing standard for an issue in a particular jurisdiction
- how a statute, regulation or doctrine is being interpreted and applied
- the arguments on both sides of an unsettled question

Its own sample prompt, on how California courts have treated executive non-compete agreements since 2020, is a question of the first kind.